"Send me the hostnames and ports, and tell me what to do about our forward proxy." That request from a network administrator lands on an engineer who builds a maintenance-scheduling tool for a regional bus operator. He wants Claude to call the tool's internal MCP server through an MCP tunnel in Claude Enterprise. So far his list of connection details is guesswork pieced together from logs.

He can replace that list with the Network requirements reference page for MCP tunnels in Claude Enterprise. It documents exactly the three things the administrator asked about: hostnames, ports, and forward proxy settings.

The tunnel's own proxy has separate settings, such as `upstream.allowed_ips`, and those belong to a different reference page, Configuration, which covers proxy settings and chart values. For the administrator's ticket, the engineer opens Network requirements and copies the details from there.